Follow-up turns after a summary do not pay for that summary's generation again. Once Claude's threshold compaction beta (`compact-2026-01-12`) has condensed a conversation, resending the resulting block incurs no additional compaction cost, and the top-level usage fields on those turns stay correct unless a new compaction fires. The mere presence of per-step usage proves nothing, since every response under the beta includes `usage.iterations`. Look for an entry of type `compaction` to spot a newly written summary.